A cluster with no trusted certificate authority configured yet needs a new ConfigMap before self-hosted Claude Managed Agents will trust an SMTP certificate that your own authority issued. With the certificate saved as `ca.pem`, run:

```bash
kubectl -n cma-server create configmap cma-trusted-ca --from-file=ca.pem
```

Enter `cma-trusted-ca` as the value of `server.trustedCA.configMapName` and restart the Kubernetes server. Skip the creation step if that value already names a ConfigMap: other connections can rely on its `ca.pem`, so add your certificate to it and then restart.